Claude for PowerPoint is Anthropic's add-in for building decks in Microsoft PowerPoint. In its December 16, 2026 post "Advancing Claude for Microsoft 365", Anthropic said the add-in had become better at two things. One was following a company's own templates, and the other was choosing charts that make sense for the user's data.